**In what order do I call the Claude Tag list endpoints to walk all our Slack channels?**

Workspaces come first, then channels. Call List Slack Workspaces with `include_inherited` set to `true`. For each workspace, call List Slack Channels the same way. Identify the workspace by Slack's own ID from `slack.workspace_id`, a value such as `T01ABCD2EFG`, and not by its `slws_` ID. That field is `slack.workspaceId` in Java, `slack.workspaceID` in PHP, and `Slack.WorkspaceID` in C# and Go.

Read every page of each list. The lists hold only channels that are set up, and an organization with a connected Enterprise Grid must also list the channels stored under the Grid's ID. The Claude Tag API is a beta for Claude Enterprise organizations only.